The Claude Enterprise Analytics API had four of its endpoints marked legacy on October 29, 2026: `usage_report`, `cost_report`, `user_usage_report`, and `user_cost_report`. The Usage and Cost API became legacy as well. All of them remained supported. The change coincided with the beta launch of the Usage and Cost Analytics API, and Anthropic provided a migration guide for each of the two kinds of existing integration.